**Q: Our JWT library verifies the signature and the expiry. For workload authorization grants signed by a self-hosted Claude Managed Agents deployment, what is it leaving out?**

Several things. Start by restricting the signature to `RS256`, `ES256`, `ES384`, or `ES512`, verified under the key set that your authorization server trusts for the grant's `iss`. Then confirm all of these:

- The `typ` header is `oauth-wag+jwt`.
- `aud` holds your authorization server's issuer URL.
- `exp` hasn't passed.
- `jti` is new, meaning you haven't accepted it before.

These checks cover the token itself. You also need to confirm that `iss` and `agent_id` name an agent the operator listed for you, and that the agent is allowed the requested `resource` and `scope`. Run all of it on each request.